Customers of a genealogy site wait hours while old parish registers are digitized. The developer's MCP server reports a percentage complete, and she wants the agent to relay it. She also assumes the session sits idle during the wait.

Neither holds for MCP Tasks, the long-running MCP calls in Claude Managed Agents sessions with async tools (beta, header `managed-agents-2026-04-01`). The agent can't see a running task's progress, even if the MCP server reports it, so a progress bar can't come from the agent. The thread stays `running` for the duration of the task, so runtime accrues.

Her event handling needs nothing new. An MCP Task has the same events as any other MCP tool call, and its `agent.mcp_tool_result` event arrives when the call ends. That event is her signal that the call is over.